# Worked example: CAISey asks which household is meant

This example follows the rules in `providers/cais/ask-caisey.md`, a file in Anthropic's Claude for Financial Advisors plugin that tells Claude how to question CAISey, CAIS's assistant, through the `ask_caisey` tool.

**The situation.** Claude has been handed "the Vasquez household" as its subject and asks for the household's alternative investment positions. The answer contains no figures. CAISey lists two records, "The Vasquez Household" and "Isabel R. Vasquez", and asks which one is meant. The file warns that CAISey may respond this way, and reports that it has done so even when the question named the household exactly as CAIS records it.

**The comparison.** Names are compared with six things set aside: case, spacing, punctuation, a leading "the", the word "household" and a middle initial. On that basis the first record matches the subject and the second does not. Had the subject been "Isabel Vasquez", it would have matched "Isabel R. Vasquez".

**The reply.** Exactly one listed household matches, so Claude replies once, in the same thread, with the name as CAISey listed it and nothing more:

> The Vasquez Household.

CAISey then answers the question first asked. The file says this step is not resolving identity, because the household is the one Claude was handed and the reply only tells CAISey which of its records carries that name.

**The note.** The other listed household goes in `notes`, as CAISey wrote it: "CAISey also listed: Isabel R. Vasquez."

**Other endings.** If no listed household had matched, or more than one had, Claude would ask nothing more and return `IDENTITY MISMATCH` with every household listed. The same status, with what CAISey listed, applies if CAISey asks again after the one reply.